**`session.thread_created`**

`session.thread_created` (`BetaManagedAgentsSessionThreadCreatedEvent`) is an event in beta Managed Agents sessions on Amazon Bedrock. It is emitted when a child thread is created, and it is written to the output stream of the parent thread. That placement lets clients observing the session see that a child was created. The type can be passed in the `types[]` filter of `GET /anthropic/v1/sessions/{session_id}/events`.